**Troubleshooting unexpected authentication in Claude Code**

When Claude Code authenticates in an unexpected way, a few familiar errors are worth ruling out. The user may believe a subscription is covering the work while an API key in the environment is taking priority. That key might come from a forgotten line in a shell configuration file such as `~/.zshrc` or `~/.bash_profile`. Another possibility is that the terminal was never restarted after an environment variable changed. Each of these errors concerns the handling of `ANTHROPIC_API_KEY`.